**The client I give to `Anthropic(...)` is already `httpx2`. My custom auth class and logging hooks live in another module and still import `httpx`. Do they count? (Python SDK 1.x)**

They do. Converting only the outermost object passed to `Anthropic(...)` leaves the job unfinished, because your own middleware plugs into the same HTTP client. In the `anthropic` Python SDK 1.x that client is built on `httpx2`, the API-compatible fork of `httpx`.

Two edits apply to that module. Re-base the `httpx.Auth` flow onto `httpx2.Auth`. Then update the type annotations on your `event_hooks` callables, the functions the HTTP client calls with each request or response: they now receive `httpx2` types, so an annotation of `httpx.Response` becomes `httpx2.Response`. The attributes on those objects are identical.